During a planning meeting for a fleet-maintenance scheduler, someone suggests that running the agent's commands on the company's own hardware would also change how long its conversations are stored. The developer checks before it goes into the design document.

In Claude Managed Agents (beta), the choice between a cloud environment (Anthropic runs the sandbox) and a self-hosted sandbox (you run it) moves where tools execute. It does not reroute the conversation. Under both options, the conversation history and tool results go to the Managed Agents service, which Anthropic operates, because that is how the model receives the result of each tool call. Neither option alters how long Managed Agents keeps conversation history, and neither alters its compliance coverage. The team should pick an environment by where the scheduler's tools must run.